**A server entry that produces a warning and never loads**

Amara copied a tool server definition from a colleague's application into her project's `.mcp.json`, the file that lists MCP servers for Claude Code. The tools never appear, and Claude Code shows a warning about the entry. It contains this field:

```json
"type": "sdk"
```

The behavior is intended. Claude Code 2.1.274 (September 17, 2026) began skipping `"type": "sdk"` MCP entries with a warning. This type stands for an in-process server, and only an SDK host application can register one of those.

Moving the entry elsewhere would not help Amara, because the rule covered four places: `.mcp.json`, settings, plugins and agent files. If she needs the in-process server, the SDK host application has to register it, and a Claude Code configuration file cannot do that job.